`{"type": "multiagent_20261001"}` with no other members is not an empty configuration in Claude Managed Agents (beta). On create, each omitted member of this `multiagent` block takes its default:

- `workflows` (background programs that run many agents in phases): enabled
- `subagents` (delegation to other agents): enabled
- `advisor` (a model consulted mid-turn): disabled

An agent that should not start workflow runs therefore needs `workflows: {"type": "disabled"}` written out. The type isn't accepted on Amazon Bedrock.